`EnforceOrgIdentities` is the `Sid` of an example resource control policy (RCP) statement edited to admit Anthropic for Enterprise Frontier Safeguards (EFS, in beta) customer-owned storage on Amazon S3:

```json
{
  "Sid": "EnforceOrgIdentities",
  "Effect": "Deny",
  "Principal": "*",
  "Action": ["sts:*", "s3:*", "kms:*"],
  "Resource": "*",
  "Condition": {
    "StringNotEqualsIfExists": {
      "aws:PrincipalOrgID": "o-exampleorgid",
      "aws:PrincipalAccount": "804820989669"
    },
    "BoolIfExists": { "aws:PrincipalIsAWSService": "false" }
  }
}
```

The new line is `aws:PrincipalAccount`. It exempts every principal in Anthropic's account for each action and resource the statement covers. Where that key already lists accounts, append `804820989669` to the list and don't add a second line.